Marta keeps her freelance projects under `~/work`, accepted Claude Code's trust dialog for that folder months ago, and assumed everything beneath it was covered. Yet when she starts `claude` in a plain subfolder, some of that project's configuration seems to be ignored.

This is workspace trust at work. Until you trust a project, Claude Code uses only part of its configuration, and a session can begin before that trust exists. Two cases are typical. In the first, which is Marta's, you start an interactive terminal session outside a git repository, in a subfolder of a folder you trusted, so only the parent is trusted. In the second, you run `claude -p` or an SDK session in a repository you haven't trusted or, outside a repository, in a folder you haven't trusted directly. What gets used differs between the two cases, so Marta should first identify which one she is in.